Dmitri logs the shell commands Claude Code runs so he can debug flaky workflows. When he invokes his team's `pr-summary` skill, its output clearly comes from shell commands, yet his log has no entry for them.

His logger is a PreToolUse hook, which fires when Claude calls a tool. The missing entries are injected commands: shell commands that pass a permission check and run while a skill loads. PreToolUse doesn't fire for them. To log or block them, he needs a PreSkillShellCommand hook, which receives the command in `tool_input.command` and the skill's name in `command_name`.

He should register the script on both events. In auto mode, an injected command that would otherwise need approval doesn't run during loading, and Claude can run it later as a tool call, which fires PreToolUse instead.